Funnel, the marketing analytics plugin in the Claude marketplace on claude.com, provides six media plan tools:

- `measurement_list_media_plans`
- `measurement_get_media_plan`
- `measurement_get_media_plan_run_status`
- `measurement_get_media_plan_projected_results`
- `measurement_compare_media_plans`
- `measurement_create_media_plan`

These six make up nearly half of the 13 tools in Funnel's listing that start with `measurement_`. Three of the names use the verb get, and the others use list, compare and create.